**Where do I get the client secret to hand to the Managed Agents operator?**

*Every Keycloak client I've set up before used one, along with a couple of flows left enabled.*

This client authenticates differently. For a self-hosted Claude Managed Agents deployment, turn **Client authentication** on and select **Signed JWT** on the **Credentials** tab. Make **JWT Authorization Grant** the only flow, and allow the identity provider that you added for the deployment.

Two more settings need care. The client ID must not be the deployment's issuer URL, so choose another name. On the **Advanced** tab, add a **Custom audience mapping** from that provider to the realm's issuer URL, which for a realm called `tickets` could look like this:

```
https://keycloak.example.com/realms/tickets
```